**Q: I'm hesitant to set up meeting prep and recap routines in my DM with Claude Tag. Will teammates see the posts, or could Claude start emailing people and moving my meetings?**

Neither happens. You are the only person who can read your direct message (DM) with Claude Tag. When Claude runs these routines, meaning the recurring posts you set up once, it sends nothing on your behalf. The morning prep notes stay in the DM, and the Friday recap is a draft note that you can choose to forward.

Your calendar changes only when you ask. For instance, Claude creates an event to block time if you request one and your calendar connector is on your Claude account.